The Subframe plugin for Claude follows a design workflow that begins with inspiration drawn from real apps and landing pages. Next, the user compares design variations side by side on Subframe's design canvas, which is shown in the chat. Any design can be opened fullscreen for review and visual editing, and this works on desktop and on phones.